**Unbounded growth, stale files and path traversal in agent memory**

An agent's persistent note store raises three practical concerns: files can keep growing, old files can sit unused, and a path can try to escape the intended directory. On the client side, a developer can monitor file sizes for the first, think about removing files untouched for a long period for the second, and validate against path traversal for the third. Together these measures make up storage hygiene for the memory tool in the Claude API, which keeps its files under `/memories`.